**FAQ: turning off, saving, and removing skills in Claude**

*I want a skill I installed from my organization's directory out of my way. Do I lose it?*
No. On Team and Enterprise plans, toggling off a directory skill clears it from your sidebar, but the directory still holds it and you can re-enable it later.

*How do I delete a custom skill I uploaded?*
A custom skill is one you made to teach Claude your own workflow. Click it in your skills list to open its details and disable it using the toggle in the upper right corner. Next, click the "..." button beside the toggle, choose "Delete," and click "Delete" again in the confirmation prompt.

*Can a deletion be undone?*
You can add the skill again by re-uploading its file, so keep a copy if you might want it back.

*How do I get that copy?*
For a custom skill you created or uploaded, click it in the skills list, open the "..." menu next to the toggle, and pick "Download."

*When else should I download?*
Do it before migrating a personal account to a Team or Enterprise organization. Custom skills are not carried over in that migration, so save any you want to keep beforehand.

*How do I stop my account's skills from syncing into Claude Code?*
Claude Code v2.1.273 or later loads the skills enabled in your Claude settings when you sign in with the same Claude account. Setting `syncClaudeAiSkills` to `false` in your Claude Code settings stops that syncing.